Whenever a video streaming service goes down, its responders need more access in Claude than their everyday jobs give them. The developer of the paging integration has been messaging an admin each time to change permissions by hand.

A Claude Enterprise organization can prepare for this ahead of time. Pre-provision an incident-responders group whose custom role grants the broader access, then add the responder to that group for the duration of the incident. Since the group already exists, the integration makes only one call when the page fires. In the Python SDK's beta namespace:

```python
client = anthropic.Anthropic()

member = client.beta.organization.rbac_groups.members.add(
    "rbac_group_01UvWxYzAbCdEfGhIjKlMn", user_id="user_01AbCdEfGh"
)

print(f"user_id: {member.user_id}")
print(f"rbac_group_id: {member.rbac_group_id}")
```

The first argument is the group's ID. The response includes `user_id` and `rbac_group_id`. Remove the member again once the incident system marks the incident closed.